**I was told that launching Claude Code a second time always brings back features that were missing on first launch. I've launched it five times and nothing changed. What gives?**

"Always" overstates it. Claude Code enables some features through feature flags fetched from Anthropic, and the second launch helps when the first session fetched those flags and saved them on the machine. In some setups, sessions after the first also start without freshly fetched flags. Two examples:

- **A clean environment on every run.** In a CI container, or anywhere without the flags an earlier session saved, every run is a first session.
- **A gateway token with no API key.** With `ANTHROPIC_AUTH_TOKEN`, no API key, and `ANTHROPIC_BASE_URL` pointing at a host other than Anthropic's, Claude Code has no credential to fetch flags with.